The chart guide in the create-viz skill, part of the Data Analyst plugin in Anthropic's knowledge-work-plugins repository, has an entry for part-to-whole composition, meaning data that shows how components make up a total. It recommends a stacked bar chart or an area chart for this relationship. The entry also carries a warning about pie charts, which are to be avoided unless there are fewer than 6 categories.